Channel setup in the Claude Tag API (beta, Claude Enterprise only) does two things: it gives a Slack channel an ID in the API, and it stores the channel's settings for Claude Tag, which is Claude working as a teammate in Slack. It does not add Claude to the channel in Slack. The Python SDK call is:

```python
client = anthropic.Anthropic()
channel = client.beta.organization.claude_tag.slack_channels.create(
    slack={"workspace_id": "T01ABCD2EFG", "channel_id": "C05HJKL6MNP"},
    settings={"instructions": "Answer in the language of the question."},
)
```